**Q: I configured my Entra audience app registration for v2.0 tokens. I assume the Claude Console's Connect workload wizard defaults to v2.0, so I can just click through?**

No, you have to change it. After you select the **Microsoft Entra** tile in the **Connect workload** wizard, the **Token issuer** selector defaults to v1. That default serves tenants whose existing app registrations emit v1.0 tokens.

For v2.0 tokens, select **v2.0 (login.microsoftonline.com)**. The choice matters because, in Workload Identity Federation for the Claude API, the registered `issuer_url` must match the token's `iss` claim exactly. A v2.0 token carries `https://login.microsoftonline.com/<TENANT_ID>/v2.0` in that claim. If you are unsure which version you have, decode a sample token and read its `ver` claim.